A freelance web developer keeps a spreadsheet of every add-on she installs, with a column for the pieces each one brings along. She is filling in the row for Gabbiere, a plugin by GLP Labs in the Claude marketplace, and needs to know how many parts it has and of what kind.

The "What's included" part of the Gabbiere listing names a plugin's contents and labels each item with its type. For Gabbiere there is exactly one entry:

```
register.tsx
```

Its type label is Hook. No other component appears in the list, so her row needs only a single line: one hook, named `register.tsx`. In the description column she can copy the listing's own tagline for the plugin, "What the AI is doing, in plain words, under every action."